**Troubleshooting exceptions in the Claude support chatbot's Python `ChatBot` class**

The `ChatBot` class from Anthropic's customer support guide uses the Anthropic Python SDK and offers Claude one client-side tool, `get_quote`. It raises two exceptions of its own.

*"An unexpected tool was used."* A tool definition executes nothing. It only lets Claude tell the application which tool to use and with what arguments, so each definition needs matching application code. The class recognizes a request when the last block of the response has type `tool_use`, then pulls out the function name, the arguments and the tool use ID:

```python
if response_message.content[-1].type == "tool_use":
    tool_use = response_message.content[-1]
    func_name = tool_use.name
    func_params = tool_use.input
    tool_use_id = tool_use.id
```

The name and arguments go to a dispatcher:

```python
def handle_tool_use(self, func_name, func_params):
    if func_name == "get_quote":
        premium = get_quote(**func_params)
        return f"Quote generated: ${premium:.2f} per month"

    raise Exception("An unexpected tool was used")
```

Any name besides `get_quote` reaches the final line. If you added or renamed a tool definition, give the dispatcher a branch whose string matches the definition's `name`.

*"An error occurred: Unexpected response type."* To find a reply for the customer, the class takes the first content block whose type is `text`:

```python
text_block = next(
    (block for block in response_message.content if block.type == "text"), None
)
```

A result of `None` means that the response held no text block, and the exception follows. The same search is applied in two places: to a response that does not end in a tool call, and to the follow-up response requested after a tool result has been sent. Inspect the `type` of each block in `content` to see what came back.